Three chores come with letting an agent use outside services on behalf of people: operating a secret store, passing tokens along on every call, and remembering which end user a given action belonged to. Claude Managed Agents, a beta product, removes all three by having third-party credentials registered once and then referenced by ID at the moment a session is created. The authentication primitives behind this are called vaults and credentials.